**Getting an agent's HTML report onto your own disk**

Once a Claude Managed Agents session (a running agent in its container) has written `report.html` to `/mnt/session/outputs/`, copying it to a local machine takes three steps in Python. First, search the session's file list for the matching name. That list, called `outputs` below, comes from the beta Files API with `scope_id` set to the session ID and the `managed-agents-2026-04-01` beta header. Second, fetch the file by its ID. Third, write the bytes to disk. The fetch is handled by `client.beta.files.download`.

```python
report = next((f for f in outputs.data if f.filename == "report.html"), None)
content = client.beta.files.download(report.id)
Path("report.html").write_bytes(content.read())
print("Downloaded report.html")
```